`Speed = Speed.Fast` is the line that switches on fast mode for a Claude API request in the C# SDK. It sits in the `MessageCreateParams` initializer beside `Model`, `MaxTokens` and `Messages`, and the request goes out through the regular `client.Messages.Create` method. The example uses `claude-opus-5-5`, and `[...]` stands for the conversation's messages.

```csharp
var response = await client.Messages.Create(new MessageCreateParams {
    Model = "claude-opus-5-5", MaxTokens = 4096,
    Speed = Speed.Fast,
    Messages = [...],
});
```